On the last Friday of each month, a freelance marketer assembles a summary for a dental clinic. The dentist has no logins to the ad or analytics accounts and just wants a document to read.

The Claude marketplace listing for the Opus Growth plugin includes a feature titled "Writes the report from one sentence". According to that listing, a one-sentence request produces a report that combines ads, GA4 (Google Analytics 4) and Search Console data in one PDF, and the reader needs no account. The freelancer would describe the report she wants in a single sentence and pass the resulting PDF to the dentist, who can read it without signing up for anything.